To show how an AI agent differs from a tool that only proposes snippets, Anthropic walks through five steps the agent takes on a single feature. It locates the endpoint in question, studies how that endpoint is currently implemented, writes new logic in line with the project's patterns, brings the related tests up to date and makes sure the work fits with the database queries already in place. The requirement behind these steps, in Anthropic's article on transitioning to agentic coding, is "add pagination to the user listing API."